**Index validation in `rerank_results`**

`rerank_results`, the Python reranking function in the Claude Cookbook's "Retrieval augmented generation" guide (July 2, 2024), checks the document indices that Claude returns before using them. Values that raise `ValueError` on `int()` conversion are skipped. Indices that are not below `len(results)` are dropped. At most the first `k` survivors are kept, `k` being the requested number of documents.

```python
for idx in indices_str.split(","):
    try:
        relevant_indices.append(int(idx.strip()))
    except ValueError:
        continue  # Skip invalid indices
relevant_indices = [idx for idx in relevant_indices if idx < len(results)]
reranked_results = [results[idx] for idx in relevant_indices[:k]]
```